A podcast producer who also codes records panel discussions through his own Windows video app. For each captioned line he wants to know who spoke, what was said and when.

All three come from one object in the live transcription example for the Windows Video SDK, part of the partner-built Zoom plugin in Anthropic's knowledge-work-plugins repository. Each caption arrives as an `ILiveTranscriptionMessageInfo*`. Its `getSpeaker()` returns an `IZoomVideoSDKUser*`, whose name is read with `getUserName()`. Its `getMessageContent()` returns the text as a `const zchar_t*`, and `getTimeStamp()` gives the time. The example null-checks the info, the speaker and the text before storing values in `msg`, its `TranscriptionMessage` struct:

```cpp
if (!info) return;

IZoomVideoSDKUser* speaker = info->getSpeaker();
if (speaker) {
    msg.speakerName = speaker->getUserName();
}
const zchar_t* text = info->getMessageContent();
if (text) {
    msg.text = text;
}
msg.timestamp = info->getTimeStamp();
```